Bakeries use a tablet app to plan production, and its screens are built from native components, with no HTML anywhere. The owner's settings screen needs a way to start Linked billing, part of Claude Platform OAuth (a Beta Service that can change and might not be suitable for production).

The Claude button covers this case. A button built without HTML, such as in a mobile or desktop app, uses the file `claude-logo.svg` as its logo. The Linked billing wording is "Link your Claude organization". Colors and sizes are the same as on the web button, including a 40-pixel height and a 20 by 20 pixel logo at 14-pixel text. When resized, they scale together, apart from the border and focus outline. The app also hides the logo from screen readers, as the web button does with `aria-hidden="true"`, because the words already name the button.